Usage & Cost Reports on Claude Platform is a legacy feature with two endpoints, `usage_report` and `cost_report`. Both are curl-only: the SDKs do not include them. The page at `https://platform.claude.com/docs/en/manage-claude/usage-cost-api.md` documents the endpoints and says which platforms offer them. A migration table from these legacy reports is part of the documentation for the Usage and Cost Analytics API.